Each kind of read access in Zoom MCP (Model Context Protocol) maps to its own scope, as the Zoom plugin's `zoom-mcp` skill lays out. Listing all of a user's cloud recordings falls under `cloud_recording:read:list_user_recordings`, while reading a recording's content falls under `cloud_recording:read:content`. Viewing a meeting's assets uses `meeting:read:assets`, and searching and viewing meetings uses `meeting:read:search`. A search that spans Zoom Meeting, Zoom Chat and Zoom Doc and returns the most relevant results for a query is covered by `ai_companion:read:search`.